# Code review: a Python text scanner for Inference hooks frames

This function was submitted for an AI security server, the HTTPS service that Anthropic calls for allow or deny verdicts under Inference hooks (Claude Enterprise organizations only). It searches the transcript in a frame's `messages` for an unreleased project name.

```python
import re

def mentions_project(frame):
    for message in frame["messages"]:
        for block in message["content"]:
            if block["type"] == "attachment":
                if re.search(r"^Project Heron", block["text"], re.M):
                    return True
            elif block["type"] not in ("text", "tool_use", "tool_result"):
                raise ValueError("unknown block")
    return False
```

**Only attachments are scanned.** Document text can arrive in an `attachment`, a `text`, or a `tool_result` block, and all three need checking. When Claude gets just a file path for an attachment, the transcript holds only what tools return from that file.

**A null crashes the search.** An attachment's `text` may be `null`; an image arrives that way, with `file_name` null as well. A `text` block's `text` and a `tool_result` block's `content` are not nullable.

**The pattern is anchored.** With async tools, where an application answers a call right away and sends the output later, the API can add a header in a result or a prefix on each line of late output. A `^` anchor or a multi-line pattern can miss that output. Match inside a line.

**Unknown blocks raise.** An unrecognized `type` is a forward-compatible addition. Only `type` is guaranteed on it, and it must not cause the request to be rejected.

Revised:

```python
FIELD = {"text": "text", "attachment": "text", "tool_result": "content"}

def mentions_project(frame):
    for message in frame["messages"]:
        for block in message["content"]:
            field = FIELD.get(block["type"])
            if field is None:
                continue
            if "Project Heron" in (block.get(field) or ""):
                return True
    return False
```